**Q: I was reading the chart index in Anthropic's initiating-coverage skill and the required list jumps from chart_18 to chart_28. Am I right that the gap is where the optional charts go?**

A: That's correct. In Task 4 (Chart Generation) of this equity-research skill, from Anthropic's financial-services repository, the 25 required charts are numbered 01–18 and 28–34. The 10 optional charts take the remaining numbers: nine of them fill the gap as 19–27, and the tenth comes at the end as 35. A report with only the required charts therefore has 25 files and skips 19 through 27. Adding between one and ten optional charts takes the total into the 26–35 range, and using all of them gives a full run from chart_01 to chart_35.